**Worked example: tracing six requests to a permission, a role and a log**

An engineer on Claude Models on Google Cloud (Anthropic managed) plans six calls and wants to know, for each, the Google Cloud IAM permission, the smallest predefined role and the audit log type.

| # | Request | Permission | Smallest role | Log |
| --- | --- | --- | --- | --- |
| 1 | `POST /v1/memory_stores` | `memoryStores.create` | User | Data Access |
| 2 | `POST /v1/memory_stores/{memory_store_id}/memories` | `memoryStores.update` | User | Data Access |
| 3 | `GET /v1/memory_stores/{memory_store_id}/memory_versions` | `memoryStores.get` | Viewer | Data Access |
| 4 | `POST /v1/dreams` | `dreams.create` | User | Data Access |
| 5 | `GET /v1/organizations/external_keys` | `externalKeys.list` | Admin | Admin Activity |
| 6 | `POST /v1/compliance/review/cases/{id}/respond` | `complianceReviewCases.update` | Admin | Admin Activity |

The role names stand for `roles/claude.viewer`, `roles/claude.user` and `roles/claude.admin`.

Calls 1 and 2 both create something, yet only the store uses `memoryStores.create`. Memories and their versions borrow the store's permissions: writes to a memory, deletion included, need `memoryStores.update`, and reads such as call 3 need `memoryStores.get`. Later changes to the store itself would use `memoryStores.update`, `memoryStores.archive` or `memoryStores.delete`, all in the User and Admin roles.

Call 4 depends on access to Dreams, a research preview feature available on request. Its other permissions are `dreams.get` and `dreams.list`, which a Viewer has, and `dreams.archive` and `dreams.cancel`, which need User or Admin.

Call 5 is a read, but every encryption key route lands in Admin Activity logs. Call 6 answers a Safety Case and closes it. Entries for calls 1 to 4 depend on Data Access logs, which are off by default.